**Decision guide: where to start with Claude Compliance API integrations**

The Claude Compliance API powers Claude's integrations with security and compliance tools. Anthropic offers two starting points, and the right one depends on whether the organization is a Claude customer or a platform vendor.

**Is the organization a Claude customer that wants to connect to a partner platform?**
The starting points are the Help Center and the Compliance API documentation for Claude Enterprise and the Claude Platform. Anthropic sends customers there when they want to link their Claude instance with a supported security or compliance partner platform.

**Does the customer's tool have an integration?**
Among the providers that do are BigID, Cato Networks, Cribl, Cyberhaven, Cyera, Elastic, Forcepoint, Mimecast, RelativityOne, Rubrik, SailPoint, Smarsh, Snyk, Sumo Logic, Tenable, Trellix, Vanta and Varonis. These names are only some of the providers. A Claude customer that already runs Varonis or Sumo Logic, for instance, takes the customer route described above.

**Is the organization a platform vendor?**
Security partners follow a different route. A security, compliance or IT platform can apply to join Anthropic's network of integration partners. The invitation carries a condition: it is addressed to platforms that have built a Compliance API integration.

**The two routes side by side**

| Who | Goal | Next step |
|---|---|---|
| Claude customer | Connect a Claude instance to a supported partner platform | Visit the Help Center and review the Compliance API documentation |
| Security, compliance or IT platform with a Compliance API integration built | Join the partner network | Apply to join |